Doubling the standard token prices buys up to 2.5x more output tokens per second on Claude Opus 5.5 and Claude Fable 5.2. This suits a developer who would pay more for speed, as opposed to one who wants an agent to finish sooner and also spend less by showing it the elapsed time. Choose the speed before a conversation begins, since a mid-conversation switch causes a prompt cache miss. The feature is called fast mode, and the Claude API request enables it with this field:

```json
"speed": "fast"
```